A run time of five minutes or more on eval task F1 is what participants investigate midway through Anthropic's StockPilot workshop. To diagnose it, they have Claude Code tally the tool calls in the F1 transcript by tool name. The workshop's proposed fix removes the data-dump tools, leaving the inventory agent to work on the CSVs with Bash, and `--task F1` confirms the outcome. In the 30-minute build, this step is Cycle 2.